# A short glossary of Linked billing terms

Linked billing lets an app bill Claude API requests to a customer's own Claude organization. It belongs to Claude Platform OAuth, a Beta Service whose endpoints, parameters, and behavior can change.

**Connection.** The link between one app and one customer. The customer's whole Claude organization holds it, so it survives when the employee who approved it leaves the company.

**Linked platforms page.** The page in the customer's Claude Console (https://platform.claude.com/keys/linked-platforms) where members with the Admin or Billing role manage connections and caps.

**Spend cap.** An amount in US dollars that limits what one app can bill the customer each month. The approval page calls it a monthly spend limit.

**Monthly spend limit.** A separate setting under Spend limits (https://platform.claude.com/spending/spend-limits) that limits everything the organization uses. An app's cap can be higher than it. Either one can stop billed requests with `linked_organization_spend_limit_reached`.

**Default cap.** The cap for any linked app that lacks its own, applied in full to each such app. It is set under **Default spend cap** with **Set default** or **Edit**. After **Remove cap**, an app uses the default cap or has no cap.

**`user_profile_billing_not_authorized`.** The refusal for requests billed to a customer whose connection has ended. It typically begins within about 10 seconds, provided the app still exists and no new connection has replaced the old one. A request that carries the ended connection's access token can get `401 authentication_error` instead.

**Unlinked.** The label on that customer's profile on the developer's User profiles page. The same profile can be used to link the customer again.